**`reclaim_older_than_ms`**

`reclaim_older_than_ms` (TypeScript: `reclaimOlderThanMs`; Go: `ReclaimOlderThanMs`) is an option of the work poller in the Python, TypeScript and Go SDKs. The poller serves self-hosted sandboxes in Claude Managed Agents, which is in beta, by polling the environment's work queue and giving your code each claimed session. This option takes a number of milliseconds. Work items that were claimed but never acknowledged within that many milliseconds are reclaimed.